A fix for inconsistent PDF parsing sat on the backlog at the cloud security company Wiz because of its cost: manually porting 50,000 lines of a 20-year-old Python library to Go was put at two to three months of specialized work. The engineer who gave that estimate had wanted the fix for two years and judged that no product manager would prioritize it. He eventually attempted the port with Claude Code. Anthropic's customer story names him as Liron Levin of Wiz's Data Security Posture Management team.